Gunjan Patel, Director of Engineering, Office of the CPO, is quoted on Anthropic's Claude on Google Cloud page. Patel reported: "With Claude running on Vertex AI, we saw a 20% to 30% increase in code development velocity". Patel also said that running Claude on Google Cloud's Vertex AI accelerates development projects and enables the company to hardwire security into code before it ships.